**Will a try/except catch a broken advisor call?**

*First week with the Claude API. I wrapped my Python `client.beta.messages.create` call in a try/except so I'd notice when the advisor tool can't answer. Is that enough?*

No, because the request still succeeds. The advisor tool (beta, header `advisor-tool-2026-03-01`) lets the executor, the model doing your task, consult a stronger advisor model mid-generation. A failed consultation is reported inside the response, in the `content` of the `advisor_tool_result` block:

```json
{
  "type": "advisor_tool_result",
  "tool_use_id": "srvtoolu_abc123",
  "content": {
    "type": "advisor_tool_result_error",
    "error_code": "overloaded"
  }
}
```

The executor is handed that error and keeps working with no further advice. To notice the failure, scan the returned blocks for the content type `advisor_tool_result_error` and read `error_code`.